An operations agent for a hotel chain is being converted so that every slow tool replies at once and delivers its output afterward. One tool, a lookup in an integrations catalog, returns `tool_reference` blocks, and the developer asks whether it can follow the same pattern.

It can't deliver those blocks that way. In async tools on the Claude Messages API, a running result is a `tool_result` with `status: "running"`, and a late result is one sent afterward for the same call. Their `content` follows the rules for any `tool_result` block, with one exception: neither can contain `tool_reference` blocks.

For the catalog tool, let the work finish and then send the blocks in one final result as the call's first result. Nothing in a tool's definition marks it as async, so the app makes this choice per call, and the other slow tools can keep using running results.